`initialPrompt` is an optional string field of `AgentDefinition`, the TypeScript Agent SDK type for configuring an agent programmatically. When the agent runs as the main thread agent, the text in `initialPrompt` is auto-submitted as the first user turn. It differs from the required `prompt` field, which holds the agent's system prompt.

```typescript
const agent: AgentDefinition = {
  description: "Use for repository triage",
  prompt: "You triage repositories.",
  initialPrompt: "List the open problems in this repository."
};
```